**Letting Agent SDK tools reach files outside the working directory**

Sometimes an agent built with the Claude Agent SDK needs files that sit beyond its working directory, for example a second repository next to the one set in `cwd`. You can open those locations to its tools by adding their paths to the session options. Doing so grants access to the files and does not bring in configuration from those locations. TypeScript calls the option `additionalDirectories`, and Python calls it `add_dirs`.